**Q: My MCP server ignores `--verbose` when I start it through the MCP Inspector. It works when I run the server directly. Why?**

The Inspector is parsing that flag itself. With a stdio server (a process that the MCP Inspector spawns), everything positional is treated as the server's command line, but arguments meant for the server have to come after a `--` separator. Leave the separator out and `--verbose` is consumed by the Inspector and never reaches your process.

```bash
mcp-inspector node build/index.js -- --verbose --config /etc/myserver.conf
```

In this command, `node build/index.js` is the process that the Inspector spawns. Both `--verbose` and `--config /etc/myserver.conf` follow the `--`, so they are passed to your server.